DeepIP is an AI patent intelligence platform. Its connector appears in the Claude marketplace on claude.com under the tagline "Patent search, file history, and litigation tools." Once connected, Claude can search and retrieve material from patent and IP-legal sources, where IP stands for intellectual property. The listing sits at https://claude.com/marketplace/plugins/deepip and carries an "Add to Claude" button.